Claude Code cloud sessions in an Anthropic-hosted environment begin without workspace trust. Two entries in a repo's `.claude/settings.json` depend on that trust, so they have no effect there even though the file arrives with the clone. The first is the set of `allow` permission rules, and the second is `additionalDirectories`. A developer who commits either one and then sees it go unused in an Anthropic-hosted cloud session is seeing the expected behavior.